**Q: What happens when the agent pushes its code in riv2025-long-horizon-coding-agent-demo? How does a live preview link end up on the issue?**

In this Anthropic repository, the current build's output goes to a branch named `agent-runtime`, and a push to that branch triggers two GitHub Actions workflows. `deploy-preview.yml` is the one behind the link: it builds the generated app, deploys it to S3/CloudFront and posts the URL to the GitHub issue. `deploy-infrastructure.yml` covers the infrastructure side. It runs CDK synth, test and deploy, writes `deploy-state` to SSM (AWS Parameter Store, which the project uses for state coordination) and triggers the frontend build.